**`HTTP_PROXY`, `HTTPS_PROXY` and mTLS for OpenTelemetry in Claude Code**

`HTTP_PROXY` and `HTTPS_PROXY` became supported for OpenTelemetry (OTEL) in Claude Code 2.0.17, released October 15, 2025. In that version, `CLAUDE_CODE_DISABLE_NONESSENTIAL_TRAFFIC` was also extended to disable fetching of release notes. An earlier release, Claude Code 1.0.126 of September 26, 2025, had added mTLS support for HTTP-based OpenTelemetry exporters and had enabled the `/context` command for Bedrock and Vertex.